**Q: I keep every login in 1Password. Claude Duet launched already able to use those to sign in to websites, didn't it?**

No, that was announced as a future ability. Anthropic's article introducing Claude Duet, its app where Claude works as a proactive agent, described 1Password sign-in as "coming soon." The plan it stated is that Claude Duet will be able to sign in to sites using logins you have saved in 1Password, with your permission. On credentials in general, Anthropic says Claude Duet follows the design used for Claude Managed Agents, so it never directly sees your passwords or sign-in tokens.